Which Zoom SDK does the React Native app actually use? A preflight begins by settling that it is a custom session flow on the Video SDK, not the Meeting SDK, and that session events, not meeting semantics, drive both the interface and the app's state. On wrapper platforms, JS/native bridge synchronization has to be checked as well. These items make up step 1, "Confirm Integration Surface", of the Video SDK React Native 5-Minute Preflight Runbook in the partner-built Zoom plugin for Claude.